**Visibility into staff access, and where it stops**

An organization that sends data to a model provider cannot directly observe whether the provider's employees read it. Anthropic addresses this for eligible customers with Access Transparency, which turns human access by Anthropic personnel into an audit record that the customer receives through the Compliance API. Contract terms or an Anthropic account representative settle whether a given customer is eligible.

The record documents access that is already restricted. Anthropic personnel reach customer content only under defined conditions. The purpose is either safety review or incident response, and a published reason code stands behind every human access.

The platform that carries the traffic also matters, because partner-operated platforms are excluded. Google Cloud needs the most care, since two offerings share most of a name:

* **Claude Models on Google Cloud (Google managed)** is operated by the partner. Access Transparency does not cover it.
* **Claude Models on Google Cloud (Anthropic managed)** is one of the platforms where Access Transparency turns on automatically for a workspace, for organizations that have Enterprise Frontier Safeguards or Enterprise Data Controls and take certain steps in that workspace.

AWS shows a similar split. Amazon Bedrock is partner-operated and not covered, whereas Claude Platform on AWS has the same automatic per-workspace behavior as the Anthropic managed Google Cloud offering. A customer on Amazon Bedrock or on the Google managed offering should refer to that platform's own transparency controls.